Three setup calls succeeded for a campsite-reservation site, and its developer is about to close the task of giving a GitHub Actions job keyless access to the "Production" workspace. A machine identity, a trusted issuer and a matching rule all exist. One step is still missing.

In the Admin API's workload identity federation, exchanging the job's token needs more than the rule. The service account that the rule targets must also belong to the rule's workspace. The Python SDK adds it like this, where `sa` is the service account:

```python
client.beta.organization.service_accounts.workspaces.add(
    sa.id, workspace_id="wrkspc_...", workspace_role="workspace_developer"
)
```

The `workspace_id` is the same one given to the rule, and the call needs an `org:admin` OAuth token. The exception is the Default Workspace: a service account is already in it, so a rule pointing there skips this call.